# How to build a "show more" prompt for Message Batches in Python

A command-line tool should print one page of Message Batches and fetch another only when the user asks. List methods in the Claude API are paginated, and the page objects of the Anthropic Python SDK give the granular control that this tool needs.

```python
from anthropic import Anthropic

client = Anthropic()

page = client.messages.batches.list(limit=20)
while True:
    for batch in page.data:
        print(batch.id)
    print(f"next page cursor: {page.last_id}")
    if not page.has_next_page():
        break
    print(page.next_page_info())
    if input("Show more? ") != "y":
        break
    page = page.get_next_page()
```

1. The list call returns the first page, and `page.data` contains that page's items only.
2. `page.last_id` is the next page cursor.
3. `.has_next_page()` ends the loop when nothing is left to fetch.
4. `.next_page_info()` reports the details with which the next page will be requested.
5. `.get_next_page()` retrieves that page.

This version is synchronous. Async code puts `await` before the list call and before `page.get_next_page()`.

The tool has no retry code, because the SDK retries certain errors by default: connection errors, timeouts, and the statuses 408 Request Timeout, 409 Conflict, 429 Too Many Requests and 5xx server errors. A response can overrule its status with an `x-should-retry` header set to `true` or `false`, which the SDK follows when it is present.